**The `plugin_id` path parameter**

`plugin_id` is the path parameter of List Plugin Versions, an endpoint in Anthropic's Plugins API for Claude Enterprise organizations. It is a string holding the ID of the Plugin whose versions are listed, and it carries the prefix `plugin_`, as in `plugin_01JyHfbRkZvD1gW7oTqXc3Ne`. With that ID, the request line reads:

```
GET /v1/organizations/plugins/plugin_01JyHfbRkZvD1gW7oTqXc3Ne/versions
```